Data about effort and thinking became available to Claude Code's status line in version 2.1.119, through the stdin JSON fields `effort.level` and `thinking.enabled`. Telemetry about tools grew as well. The size of a tool's input appears as `tool_input_size_bytes` on the OpenTelemetry `tool_result` event, while `tool_use_id` appears on both `tool_result` and `tool_decision`.